**No admin setup step for Team organizations**

An admin of a Team plan organization who looks for a setup step that lets members use their own claude.ai tools, such as a calendar or email, with Claude in Slack channels has none to perform. The capability is already turned on for all Team organizations. It is the Claude Tag feature called personal connectors in channels, and members can use it with the connectors they have added to their own accounts.